Fast mode for Claude Opus 4.6 received a deprecation notice on May 28, 2026, with removal set for approximately 30 days after launch. Fast mode is the option that produces output tokens significantly faster at premium pricing. Anthropic named two migration targets for affected users: fast mode for Claude Opus 4.8 and fast mode for Claude Opus 4.7. The Claude Opus 4.8 option was a research preview on the Claude API only.